# Questions about admin and custom roles in Claude Enterprise

**Which roles let someone change settings?**
The admin roles do: Primary Owner, Owner and Admin. Claude Enterprise has two other kinds of role. The User role covers what members can do in Claude, including capabilities, model access and the tools Claude may use on their behalf. Custom roles are permission sets that the organization defines.

**Can an Admin see billing?**
No. An Admin can manage members, for example by inviting them, but viewing billing and editing caps both require Owner or above.

**What separates an Owner from the Primary Owner?**
One action separates them. An Owner can take every admin action except granting or removing the Primary Owner role, and the Primary Owner can do that as well.

**What if none of the built-in roles fits?**
Define a custom role, which can carry admin or user permissions. A custom admin role specifies which admin actions it may perform.

**What else does a custom role set?**
Besides admin permissions, it sets three kinds of access. Capabilities decide which features are on, such as Cowork and Claude Code. Model access decides which Claude models the group can use. Connector permissions decide which connectors the group reaches and whether it may write through them. Each kind can differ from the organization-wide default, and the settings apply only to members whose role is set to Custom.

**Where are roles assigned?**
Roles attach to groups, which are named sets of members. Groups and their role assignments are managed in Organization settings, while the membership of each group syncs from the identity provider.